**Q: Lukka Prediction Markets Data MCP has 12 tools, and one of them is named differently from the rest. Correct?**

Correct on both counts. The Claude marketplace listing for Lukka Prediction Markets Data MCP, Lukka's read-only connector for prediction market data, shows 12 tools. Eleven of them share the prefix `prediction-markets___`, and the twelfth, `x_amz_bedrock_agentcore_search`, does not have it. The full names are:

```
prediction-markets___GetExchanges
prediction-markets___GetMarketNews
prediction-markets___GetMarketOverview
prediction-markets___GetMarketRecap
prediction-markets___GetOpenInterest
prediction-markets___GetPMCSstats
prediction-markets___GetPredictionMarketTotalVolume
prediction-markets___GetPredictionMarkets
prediction-markets___GetPredictionMarketsTaxonomy
prediction-markets___GetPriceHistory
prediction-markets___GetSimilarMarkets
x_amz_bedrock_agentcore_search
```

The prefix ends in three underscores, and every prefixed tool name begins with "Get". The letters PMCS in `GetPMCSstats` match the abbreviation for the Prediction Market Classification System, under which the connector classifies events.